# Comparison sheet: fixed token cost of each computer use tool version

Claude's computer use tool, which gives the model screenshot, mouse and keyboard control of a desktop, follows standard tool use pricing. The fixed part of its cost depends on which version a Claude API request declares.

| Declared tool | What is added | Approximate tokens |
| --- | --- | --- |
| `computer_toolset_20260801`, default members, Claude Sonnet 5 | Member definitions and tool use system prompt | 4,590 |
| `computer_toolset_20260801`, default members, other supported models | Same | 4,520 |
| `computer_toolset_20260801` with `zoom` disabled | Same, minus `zoom` | about 410 fewer |
| `computer_20251124` or `computer_20250124` (beta) | System prompt overhead | 466–499 |
| `computer_20251124` or `computer_20250124` (beta) | Each tool definition | 735 |

**Do not add the top rows to the bottom rows.** The 466–499 and 735 figures describe only the two earlier beta versions. The toolset's total of roughly 4,500 input tokens already covers both its member definitions and the tool use system prompt. The 735 figure was measured with `computer_20250124`.

**Subtracting zoom.** Disabling the member through the entry's `configs` object brings Claude Sonnet 5 to about 4,590 − 410 = 4,180 tokens and the other supported models to about 4,520 − 410 = 4,110.

**What the table leaves out.** Three costs sit outside the fixed overhead:

- screenshot and zoom images returned in tool results, billed as image input
- tool execution results sent back to Claude
- the separate token costs of bash or text editor tools, when they run alongside

**Getting real numbers.** All of these figures are approximate apart from the stated range. The token counting endpoint estimates a request before you send it, and the `usage` object in the response reports the exact count.